A code review might turn up a TypeScript handler that builds a fresh Claude Managed Agents agent every time a user request arrives and then opens a session on it. That pattern should be fixed. Agents persist after they are made, so one creation step during setup is enough. The corrected design stores the agent ID from that step and has the handler pass it to `client.beta.sessions.create` on every request. The call to move out of the handler is `client.beta.agents.create`.